A refused Claude request that gets no retry, although the code correctly uses the beta Messages method, can mean that the middleware has been given no models to try. In client-side fallback, the beta Claude Platform SDK middleware that resends refused requests to developer-chosen models, having zero entries switches the middleware off. The setting to inspect in that case is the fallback list, which needs at least one entry for any retry to happen.